**Is there an authorizer value that both releases accept?**

*We keep one shared settings template for self-hosted Claude Managed Agents and use our own authorization service in place of the built-in roles. Upgrading to 0.20.0.*

There isn't one. The old release accepts only `auth.server/authorizer@v1`, while 0.20.0 doesn't start with `@v1`. Each release needs its own value:

| Release | Value |
| --- | --- |
| Old release | `auth.server/authorizer@v1` |
| 0.20.0 | `auth.server/authorizer@v2` |

Change `@v1` to `@v2` in the new release's settings, which on Kubernetes are under `server.config`, and leave the old release's settings as they are. Update your service's rules with the new action names before upgrading the servers, too.